An operations engineer at a shipping firm keeps some of his Claude add-on's helper definitions in a second folder and its event settings under a config directory. He needs Claude to find them, and he is unsure whether pointing at new locations switches off the usual ones.

In a Claude Cowork plugin, the manifest `.claude-plugin/plugin.json` can specify custom component paths. The create-cowork-plugin skill in Anthropic's knowledge-work-plugins repository shows four keys:

```json
{
  "commands": "./custom-commands",
  "agents": ["./agents", "./specialized-agents"],
  "hooks": "./config/hooks.json",
  "mcpServers": "./.mcp.json"
}
```

The `agents` key can take an array, so his second folder of subagent definitions can be listed beside the first, while `hooks` can point to a file under `config`. On his second question, the skill says a custom path "supplements, does not replace, auto-discovery". Components in the standard locations are still discovered after he adds these entries.